**Worked example: reading a 200 from Delete project**

An administrator at a Claude Enterprise organization removes a finished claude.ai project using the Compliance API's Delete project endpoint. The project is in the new projects experience and was upgraded earlier from a classic project. Its sessions published a dashboard artifact, wrote scripts to a self-hosted runner and left a report on a teammate's laptop. One user attached a spreadsheet to a message, and another owns a weekly scheduled task.

The call returns 200. The project is gone, but related content may not be, so the administrator goes through it item by item.

| Item | State after the delete |
| --- | --- |
| Remote sessions | Deleted with the project, though some can remain |
| Sessions older than the upgrade | Can remain |
| Dashboard artifact | Remains |
| Scripts on the runner, report on the laptop | Remain |
| Spreadsheet the user uploaded | Can remain |
| Weekly scheduled task | May have ended or may still run |
| Chats | Some can remain |

The pre-upgrade sessions appeared under the new project in the API's listing right up to the delete, yet that did not guarantee their removal.

The spreadsheet existed twice. When the user attached it to a message, the project took a copy of its own. Deleting the project can leave the user's upload, and deleting only the project's copy with the Delete file endpoint could have left it too.

For the weekly task, the delete stops only some of a project's scheduled tasks. If this one is still running, the user who owns it can delete it in claude.ai.

The table has two kinds of entries: published artifacts and files on computers or runners remain outright, while the other items may or may not survive.